**Two tasks left after the decision email**

Accepting a set of terms and setting up a workspace are the two tasks that remain for a company once Anthropic has approved its Verification Portal application. Both are required on Claude Platform, Claude Platform on AWS and Claude Models on Google Cloud (Anthropic managed). A company that has done neither, or only one of them, is eligible but not yet running the feature it applied for. Completing both is what switches on Enterprise Frontier Safeguards (EFS), which is in beta.